**Someone told me the creator of Respiro named a basketball player and an investor as his inspirations. LeBron James and Warren Buffett, is that right?**

Yes, those are the two people he named. Kostiantyn Vlasenko, who built the stress management iOS app Respiro, gave them as his answer in the Claude Code Day Zero Questionnaire, a set of questions for founders in Anthropic's profile of May 1, 2026. He credited LeBron James with discipline, consistency and a long-term mindset. Warren Buffett, he said, is in a very different field but has the same core traits: patience, consistency and clarity of thinking over decades. Vlasenko added that he admires people "who achieve greatness not by luck, but by staying consistent for a very long time."